**Annotated settings entry: the Foundry fast model**

A self-hosted Claude Managed Agents server with `inference.provider` set to `foundry` (Microsoft Foundry) needs this entry in its settings file to run Claude Opus 5.5 in fast mode:

```yaml
models:
  settings:
    claude-opus-5-5-fast: {}
```

**The key.** `claude-opus-5-5-fast` is a model ID. On Foundry, fast mode is a separate model: every request to it runs fast and costs more than the standard price.

**What comes before.** Deploy the `claude-opus-5-5-fast` model in Microsoft Foundry under exactly that name.

**What comes after.** Apply the settings change. Then set each agent's model to `claude-opus-5-5-fast` and leave out the `speed` field (`Speed` in C# and Go).

**What not to copy from other providers.** The per-model setting `fast_supported` is how fast mode gets enabled on `bedrock`, where it is off by default. There you set it to `true` in a model's entry if the provider serves that model in fast mode. On `foundry`, putting `fast_supported` on the standard `claude-opus-5-5` model makes every turn fail for agents that request fast mode.

The habit from `anthropic` doesn't transfer either. With that provider, or a gateway in the `anthropic-messages` format, agents set `speed` to `"fast"` and the server accepts it by default for Claude Fable 5.2, Claude Opus 5.5 and Claude Opus 5. There, Claude Opus 4.6 takes the setting but runs at standard speed, and Claude Opus 4.8 is refused, as on the Claude API.

**What this entry doesn't affect.** `foundry` also supports `web_search` and `web_fetch`, once web tools are turned on, and async tools.